**I keep seeing "The Cube" mentioned in connection with Cox Communications. What is it, and where does Claude fit in?**

The Cube is Cox's name for its rebuilt data layer, an AI-curated data architecture organized as a six-layer model. Anthropic's June 29, 2026 case study explains that the team rebuilt it because Cox's marketing and sales agents were only as good as the data beneath them.

The lower layers reference the classic machine learning the company already had and add new signals and feature stores. Claude works higher up. Eric Pace, Head of AI at Cox Communications, described the upper layers as "where we inject Claude models behind the scenes to drive insights or intelligence that we couldn't get before."